Andrés is giving feedback on a renovation estimate. He presses Enter expecting a second line in his note, and the half-written note is posted instead. In a Claude Docs comment box, that is what the key does: Return or Cmd+Return on a Mac, and Enter or Ctrl+Enter on Windows, posts the comment. To start a new line within the comment, he needs Shift+Return (Shift+Enter on Windows). To bring his business partner into the discussion, he types @ in the box to mention someone. If he changes his mind partway through, Escape discards the draft or leaves the box.